The tl;dv connector gives Claude read access to meetings recorded by tl;dv, an AI notetaker, and its listing suggests four uses for team, management and recruiting work. Users can ask Claude to recap a standup or team meeting, prepare a 1:1 or performance review from past 1:1s, turn a webinar or training call into notes, and screen recruiting interviews. Its examples include "What did the team commit to in Tuesday's standup?" and "Summarize my 1:1s with Dani over the last quarter."